**Minimal cURL call for Security posture results**

*Can someone paste a working cURL command for pulling Security posture results from the Compliance API? I want to see the raw JSON before writing any code.*

This command reads one organization's evaluated security controls:

```bash
curl --fail-with-body -sS \
  "https://api.anthropic.com/v1/compliance/organizations/91012d09-e48b-438e-a489-1bebfd8fa6f9/security_posture" \
  -H "x-api-key: $ANTHROPIC_COMPLIANCE_ACCESS_KEY" \
  -H "anthropic-version: 2026-10-21"
```

Replace the UUID in the path with your own `organization_id`, the `uuid` of a linked organization. The `x-api-key` header carries a Compliance Access Key, read here from the `ANTHROPIC_COMPLIANCE_ACCESS_KEY` environment variable, and that key needs the `read:compliance_org_data` or `read:org_audit` scope. The `anthropic-version` header is required. It is a `GET` request, and the URL ends at `security_posture` with no query parameters added.